**Leaving a background job to keep a session alive**

Before a long field season, Kofi, a geologist, starts an endless background command in his remote coding session, hoping it will stop the session from being cleaned up.

It only postpones things. In Claude Desktop on third-party (3P) 18.19841.0 or later, with `codeSessionRetentionIncludeSshAndWsl` set to `true`, a known background command delays deletion of an SSH Code session, usually until it has been idle for the `codeSessionRetentionDays` period plus 37 days. Then the app deletes the session regardless. If the app is connected to the SSH host at that point, it first ends the Claude Code process, which also stops that process's background commands.

Unsaved edits and messages waiting to be sent are lost. A process that the app couldn't end can keep running on the host, or in the WSL distribution for a WSL session.